Batch moderation is a prompting strategy for content moderation on the Claude API. The developer places several user-generated messages inside one prompt's context and asks Claude to assess which of them should be moderated, instead of sending every message in a request of its own. Its purpose is to reduce costs. The strategy comes with a condition: it fits situations where real-time moderation isn't necessary.